**Q: Can I just run `download_cli.py` on my laptop to see if my change in claude-agent-sdk-python works? What's the worst that could happen?**

It can replace your own Claude Code install. In claude-agent-sdk-python, `scripts/download_cli.py` shells out to the real installer (and to a PowerShell equivalent):

```bash
curl https://claude.ai/install.sh | bash
```

Run for real, that overwrites the `claude` binary on the developer's machine. The repository's `verify` skill has a heading that reads "NEVER run the real installer" and sets two prohibitions. Do not run `bash install.sh`. Do not invoke `download_cli.py` with `latest` or `stable`, in any mix of upper and lower case, against the real network. The skill has you test with stub executables in an isolated environment instead.